**System prompt versus user message: does placement change what a customer reads?**

Our Claude Platform product puts instructions in both places, and it uses tools and MCP servers. The customer holds their own Enterprise Frontier Safeguards (EFS) bucket.

**Answer:** Placement matters for Transcripts, the readable copies of prompts and responses that their team can open.

- **Shown:** Claude's responses, tool calls with their results, and user messages, including any text that you add to them.
- **Left out on Claude Platform:** your system prompt, tool definitions, MCP server definitions, and output schemas.

Instructions that you insert into a user message will therefore be visible. Omission from Transcripts isn't full protection either, because a customer who holds the bucket and sends requests might still infer text that you add, including the system prompt and tool definitions.